A solo founder lets an agent build most of her invoicing app, and the same date-formatting logic now lives in five files. She runs a separate cleanup pass every week and would prefer that the agent tidy things as it goes.

With Claude Fable 5.2, one prompt sentence that assigns ownership does much of this:

```text
You are the owner and long-term maintainer of this codebase, and its design is up to you.
```

The sentence makes Claude Fable 5.2 much more likely to merge duplicated code into one shared function. On small coding tasks in Anthropic's testing, the model consolidated duplicates in about 75 percent of runs with it. Without it, the rate was under 10 percent. It fits cases like hers, where improving the structure during the work is wanted. If she adds it to the system prompt, she should do so in new conversations only.